`POST /v1/deployments` (Create Deployment, Managed Agents beta in the Claude API) creates a scheduled deployment when its JSON body includes a `schedule`. The body below names the agent, the environment that defines the container configuration, the first events sent to each session, a name and a cron schedule.

```json
{
  "agent": {"id": "agent_011CZkYpogX7uDKUyvBTophP", "type": "agent"},
  "environment_id": "env_011CZkZ9X2dpNyB7HsEFoRfW",
  "initial_events": [
    {
      "type": "user.message",
      "content": [
        {"type": "text", "text": "Compile yesterday's orders into report.md."}
      ]
    }
  ],
  "name": "Daily order report",
  "schedule": {
    "type": "cron",
    "expression": "0 9 * * 1-5",
    "timezone": "America/Los_Angeles"
  }
}
```